`.contextSizeExceeded` does not cover the usual error for a prompt that is too long. In Claude for Foundation Models, the beta Swift package for Apple's OS 27 betas, this `LanguageModelError` case appears for a request over the Claude API's size limit (HTTP 413), or for an invalid request whose error message contains the word `context`. The typical too-long-prompt error arrives as an API error of a type the package keeps non-public, which a general `catch` handles.